A team whose agent rewrites parts of its history has some work to do before adopting Claude Sonnet 5.6 on the Messages API. It starts by finding the edits in its code, then swaps each one for something else; changing instructions or tools, for instance, doesn't require an edit. Where an MCP server's tools can vary, the team pins the list. The last step is a test on Sonnet 5.6 that doesn't use a batch. The result is an append-only conversation, one that only grows. Teams that leave history to a product like the Claude Agent SDK might need no changes.